# How to Label Counterparty Addresses During TRES Finance Onboarding

The `tres-onboarding` skill in the TRES Finance plugin for Claude Code includes a round trip that turns unidentified external addresses into named contacts. It spans Steps 6 and 7 of the eight-step flow, with some offline work in between.

1. **Get the export.** At Step 6, Export Unidentified Addresses, the onboarding skill invokes `tres-export-3rd-party-contacts`. It pulls every unidentified external address out of the entity's transactions and writes them to an XLSX workbook.

2. **Decide whether to pause.** The workbook has to be filled in by you, so Claude is instructed to offer a pause at this point. If you would rather keep going and label contacts later, the flow jumps ahead to Step 8, Rollup Rules.

3. **Fill in the names.** Review the workbook and label each address with who it belongs to.

4. **Resume the onboarding.** The skill tells Claude to keep track of the last step completed. Come back with something like "continue onboarding" or "where were we with onboarding [entity]?", and the instruction is to pick up at the next incomplete step.

5. **Import the labels.** Step 7, Import Contacts, runs `tres-import-contacts`, which reads your labeled contacts file and loads the address-to-name mappings into the TRES address book.

The transition message that the skill gives Claude after the export spells out the pause: "If you need time to fill in the names, we can pause here and come back to the next step later — just say 'continue onboarding' when ready."